**A Go tool run that ends without the expected summary**

A tool run in the Anthropic Go SDK can finish with no compaction even though one was scheduled. Hitting the `MaxIterations` limit or leaving the iteration loop early are two reasons. A third is a final turn that was cut off, say by `max_tokens`, with tool calls that never ran; this case prints a warning to stderr. Under the resumption beta, that warning and skip also apply when the turn's last complete block is thinking or a server tool's call or result. These rules govern compactions requested through `runner.CompactBeforeNextTurn()` with beta `compact-2026-09-04`.